**Share and later edits to a Claude plugin**

**Share**, on Claude Team and Enterprise plans, passes your later edits on to recipients. People who have the plugin turned on get your new version wherever they use Claude, including chat on the web. An update can also turn the plugin off for them, for example when the new version adds a hook. Recipients can turn it back on after that happens.